**How does the review-reputation example report end? Any next steps?**

It closes with "Do these three things this week," and each action points back to evidence earlier in the report. For Okonkwo Mechanical, the sample business used by the review-reputation skill in Anthropic's small-business plugin, the first action is to call Dana R., the highest-value quiet customer, whose review is also the one dragging the Google average. The second is to order parts before the tech leaves, since eleven signals across three sources trace to the same gap, which the report calls the whole reason the rating moved. The third is to confirm every job the day before, tied to six scheduling signals that the report says are all preventable with one phone call per job.